Site foremen use a construction-management agent to log deliveries, check crane bookings, file weather delays and much more. Any single request needs one or two of those abilities, but every Claude API call describes all of them. The developer has started writing keyword rules to guess which definitions to include.

Tool search addresses this on the platform. Tool definitions marked as deferred stay out of the model's context until Claude loads the ones it needs, so fewer input tokens are read. That matters for time to first token, which grows with every uncached input token.

The saving has a price: deferral can add a call, or add tokens elsewhere. An eval on typical foreman requests shows whether the agent ends up faster overall. Adopting tool search edits `tools`, so the switch happens between conversations.